**Hooks on either side of compaction**

Once the context window is full, Claude Code summarizes the conversation to make room, a step known as compaction. A hook, which is a user-defined handler such as a shell command, can run just ahead of that step if it is placed under the `PreCompact` event. For a command that should wait until the summarizing is done, the event to choose is `PostCompact`.